# Which elicitation limits to design for: Claude chat or Claude Code on the web

A remote Model Context Protocol (MCP) server on specification version 2026-07-28 can use elicitation to show a form or link during a tool call. Chat conversations and Claude Code on the web (claude.ai/code) treat those requests differently, so the design target depends on where the tool will run.

| | Chat conversation | Claude Code on the web |
| - | - | - |
| Fields per form | Keep to 64 | Keep to 64 |
| Form over the limit | Claude can refuse it or drop the extra fields | The form can be refused |
| Time to answer | Longest time varies, from about 90 seconds to a little under four minutes | Plan for 60 seconds, though Claude can wait longer |
| What is timed | Each answer, the whole call from its start, or both, depending on the conversation | All requests together, from the start of the call |

**If the tool runs in Claude Code on the web,** two more form rules matter. A choice should hold no more than 256 options, and the schema should use only the field types, string formats and schema keywords that the specification allows. Breaking either rule can get the form refused. The server should honor an answer and its `requestState` for at least four minutes after sending the request.

**If the tool runs in cloud sessions in the Code tab of the Claude mobile apps, or in Claude Code project threads,** the web form and time limits apply there as well. Requests appear for the owner who has the session or thread open, when it runs on infrastructure that Anthropic manages.

**If the tool runs in both chat and Claude Code on the web,** design to the tighter values: 60 seconds shared across the call, 64 fields and 256 options.